The send gate in `/oc-status` is a closing note that the skill tells Claude to append to every markdown draft it writes. `/oc-status` belongs to the litigation-legal plugin in Anthropic's claude-for-legal GitHub repository, and its drafts are status-request emails to outside counsel, one per matter. The note has a fixed position: immediately below the email body and above the run metadata. It is meant for the reviewing attorney, not the recipient, so it has to be stripped before the email is sent.